# The Bio-Research Plugin: Scope and Structure

Anthropic's GitHub repository anthropics/knowledge-work-plugins contains the Bio-Research plugin, a package built for life science researchers. Its purpose is to speed up early-stage life sciences R&D by linking Claude to preclinical research tools and databases for literature search, genomics analysis and target prioritization. Researchers can use it with Claude Cowork or install it directly in Claude Code.

The package has two kinds of parts. There are 11 MCP server integrations, which supply data sources and tools, and 5 analysis skills, which supply analysis workflows. The skills are Single-Cell RNA QC, scvi-tools, Nextflow Pipelines, Instrument Data to Allotrope, and Scientific Problem Selection.

Each MCP server sits under a category placeholder that begins with two tildes. The servers relevant to drug discovery illustrate the pattern. Under `~~chemical database`, deepsense.ai provides a database of bioactive drug-like compounds. Under `~~drug targets`, OpenTargets handles drug target discovery and prioritization. Under `~~clinical trials`, deepsense.ai provides the NIH/NLM clinical trial registry.

Not every skill processes data files. Scientific Problem Selection is a systematic framework for deciding which research problem to work on, based on Fischbach & Walsh's framework. It contains 9 skills of its own, spanning ideation, risk assessment, optimization, decision trees, adversity planning and synthesis. A researcher turns to it to pitch a new idea, troubleshoot a stuck project or evaluate a strategic decision.

The split between servers and skills also applies to licensing. The skills carry the Apache 2.0 license. The MCP servers come from their respective authors, and the terms for each one are found in that server's own documentation.